If the Claude Messages API has not finished comparing a request with the previous one by the time the response is serialized, the response still arrives and carries `cache_miss_reason: null`. If the API has no diagnostic information to give, the reason's type is `unavailable` and the request is processed normally. Neither situation blocks or fails the call, since cache diagnostics, the prompt cache comparison enabled by the `diagnostics` object, is a best-effort feature.